**Q: I called my Python MCP tool in the MCP Inspector and the room shows up twice. Did I introduce a duplication bug?**

```json
{
  "content": [
    {
      "type": "text",
      "text": "{\"available_rooms\":[{\"id\":3,\"name\":\"Room 215\",\"seats\":12}]}"
    }
  ],
  "structuredContent": {
    "available_rooms": [
      {
        "id": 3,
        "name": "Room 215",
        "seats": 12
      }
    ]
  },
  "isError": false
}
```

That output is normal. The MCP Python SDK sends a structured result like this list in two fields. `structuredContent` carries it as JSON, and `content` carries the same JSON as text for apps that read only `content`. Your server found a single available room, Room 215, which seats 12. The line `"isError": false` tells you the call worked.